`requestId()` returns the `request-id` response header as an `Optional<String>` in the Anthropic Java SDK. The method is available on a raw response, which is obtained by adding `withRawResponse()` to the call chain and has the type `HttpResponseFor` from `com.anthropic.core.http`. Include the returned ID when reporting a request to Anthropic.

```java
import com.anthropic.core.http.HttpResponseFor;
import com.anthropic.models.messages.Message;
import java.util.Optional;

HttpResponseFor<Message> message = client.messages().withRawResponse().create(params);

Optional<String> requestId = message.requestId();
```